Making the video of an embedded Zoom meeting resizable needs a single boolean inside the `customize` options. The Zoom plugin's Component View skill treats this as one of three sizing topics, alongside the initial size and resizing the container from code. For Zoom Meeting SDK Web Component View, the setting is written as follows, and its name is `customize.video.isResizable`.

```javascript
customize: { video: { isResizable: true } }
```